The **Built-in browser** switch under **Organization settings > Capabilities** is not the only control over the browser in the Claude desktop app. A Team or Enterprise organization that finds this browser restricted or turned off has a second place to look, because the same browser can also be limited or disabled by two Claude Code managed settings.